"Who on our side actually does the claude.ai part?" a backend developer at an e-learning company asks. He has been told to make a private course-authoring server usable from claude.ai, and the setup steps keep assigning tasks to an "Owner."

The steps concern an MCP tunnel in Claude Enterprise, which connects a private Model Context Protocol (MCP) server to claude.ai. In this context the word Owner covers two roles: a member with the Owner role and a member with the Primary Owner role both count.

Once Anthropic has given the organization access to tunnels, such a member finds **Tunnels** listed in **Organization settings**. The developer therefore confirms that access has been granted and recruits a colleague holding either role. One exception applies: organizations from the claude.ai research preview show the **Tunnels** page already, although they still have to request access before upgrading.